**Create Service Account Workspace Member (Claude API)**

Create Service Account Workspace Member is a POST endpoint in the Claude API that makes a service account a member of a workspace. Its path names the workspace and ends in `service_accounts`:

```
POST /v1/organizations/workspaces/{workspace_id}/service_accounts
```

The request has to be authorized by an OAuth access token that holds the `org:admin` scope. Admin API keys are not accepted for creating these memberships.